At a chain of bakeries, Ola manages an agent that plans overnight production. She wants every session to begin with a standing instruction about units, and she also wonders whether she can attach a photo of the oven schedule in the same place.

In the Anthropic Terraform provider's `anthropic_beta_deployment` resource, `initial_events` holds the events sent to each session right after it is created. A `system_message` event has a `content` list of system content blocks to append. These blocks are text-only, so the photo cannot go there. Each block requires a `text` object, and the `text` string inside it holds the words:

```terraform
{
  system_message = {
    content = [
      { text = { text = "Report all quantities in kilograms." } },
    ]
  }
}
```

For the photo, Ola can use a `user_message` event, whose content blocks include `image`.